One of the short videos from Yusuf's bakery took off on TikTok, and he would like to put money behind that same post instead of filming something new. He also wants interested customers to be able to message him about wedding cakes.

The `tiktok-ads` component of Social Ads by OG, a plugin in the Claude marketplace, lists Spark ads from existing posts, which fits his popular video, and direct message and WhatsApp ads, which fit the cake inquiries. Its listed coverage also includes campaigns, ad groups and ads, video and image uploads, identities, pixels and events, lead forms, and Smart+. The plugin operates on Yusuf's live TikTok ad account. A campaign he creates through Claude starts paused, and account changes show a preview first.